Two consultants are planning an internal tool for several client organizations. The tool is meant to read team groups and the role IDs attached to them, and one consultant assumes that every client with an API key can use it.

That assumption is wrong. The feature they need is the RBAC Groups API in the Claude API, and it is available to Claude Enterprise organizations only. An endpoint such as Get RBAC Group, which is called as `GET /v1/organizations/rbac_groups/{rbac_group_id}` and fetches one group by its ID, falls under this limit. The consultants should first check which clients are Claude Enterprise organizations and plan the group lookups for those clients alone. For any client that is not a Claude Enterprise organization, the RBAC Groups API is not available, so the tool cannot depend on it there.